**Getting the ID token without involving the browser**

In Sign in with Claude (beta), the browser delivers a one-time code, and the ID token goes straight to your back end. For an app that authenticates with a client assertion (a JWT issued by its identity provider), the JSON body has seven fields: `grant_type` set to `authorization_code`, `code`, `code_verifier` (the PKCE verifier), `redirect_uri`, `client_id`, `client_assertion`, and `client_assertion_type` set to `urn:ietf:params:oauth:client-assertion-type:jwt-bearer`. A public client omits the two assertion fields, and an app with a client secret sends `client_secret` in their place. POST the body to the token endpoint, `https://auth.claude.com/v1/oauth/token`.